# Questions and answers: commands and scripts the Claude plugin directory can follow

**How should a path look in a hook's or MCP server's command?**
Write it in full, starting from `${CLAUDE_PLUGIN_ROOT}`, which Claude Code sets to the directory where the plugin is installed. Validation in the developer portal blocks with **Command path can’t be followed** when the command uses another variable, a wildcard, a command substitution or an inline program like `python3 -c`.

**Can that logic move into a script?**
The script is checked as well. If a script that a hook or MCP server runs contains a command substitution, a shell variable other than `${CLAUDE_PLUGIN_ROOT}`, a call to another file in the plugin, a package install or a package launcher (a command like `npx` or `uvx` that downloads a package and runs it), the plugin is held for a reviewer under **Scripts the validator couldn’t follow**.

**May a script or hook point to the plugin's logo or font?**
That holds the plugin for a reviewer. Commands, hooks and scripts shouldn't refer to bundled images or fonts, and their paths shouldn't be written in backticks or code blocks. A README shows a bundled image through Markdown image syntax.

**Can an MCP server's own command be `npx`?**
Yes, for an organization with Verified status. To pin it with a lockfile, set `command` to `npx` and begin `args` with `-y` and `<package>@1.2.3`. Add no further `npx` option, don't wrap it in a shell such as `cmd /c`, and name the server's own package instead of a script runner such as `tsx` or `zx`. LSP servers fall outside this npm lockfile form.